**Decision guide: what gap-surfacer does when setup is incomplete**

The gap-surfacer skill tracks policy gaps (regulatory requirements that a policy fails to cover) for the regulatory-legal plugin in Anthropic's claude-for-legal repository. It takes gap-response owners and the escalation path from this file:

```
~/.claude/plugins/config/claude-for-legal/regulatory-legal/CLAUDE.md
```

**Are all the needed values filled in?** Then the skill tells Claude not to mention configuration at all. Config notes appear only when a needed value is empty or still reads `[PLACEHOLDER]`.

**Is the triager missing from `## Gap response process`?** Assignment stays open, and the output asks the user to set a triager with `/regulatory-legal:cold-start-interview --redo` or by editing the CLAUDE.md file above, so that new gaps get routed.

**Does the policy library name no owner for the affected policy?** The new gap is recorded as `owner: [unassigned]`. Here the remedy is different: the user is told to complete the Owner column in the policy library.

**Is a material gap overdue with no escalation path set?** The gap is reported as overdue regardless. The output adds that the path can be configured through the same `--redo` command or a direct edit of CLAUDE.md.

**Is Slack MCP unavailable after a gap is ingested?** No assignment message can be sent, so the status report states that the owner was not notified and flags the item for manual follow-up. When Slack MCP is available and `owner_slack` has a value, Claude previews the direct message, sends it only after an explicit yes, and then marks the entry `notified: true`.